**When the API stops accepting a beta header value for a tunnel certificate**

A value sent in the `anthropic-beta` header may at some point no longer be accepted by the API. For a tunnel's CA certificate managed with the Anthropic Terraform provider, the remedy has two steps: fix the list of values in the configuration, then run `terraform apply -refresh=false`. An edit limited to that list is applied as an in-place update. The list is the optional `betas` argument of `anthropic_beta_tunnel_certificate`.